**Q: If I schedule something in Claude Cowork, I have to leave my computer on overnight for it to run, don't I?**

You don't. Under the update that Anthropic announced on July 7, 2026, scheduled tasks in Claude Cowork run with no device online. Work in progress also continues in the background, so you can close the laptop, go to a meeting, and Claude keeps going. Anthropic illustrated this with client prep scheduled for Monday at 6 am. In that example, Claude works through the email threads, transcripts and recent news, then builds the briefing doc. It also drafts the follow-up email but leaves it unsent, ready for you to review.